**My little command-line tool asks the user to paste their Claude API key when it starts, so I only have it as a string at runtime. How do I get it into the Java client?**

Configure the client manually with its builder. In the Anthropic Java SDK that takes three calls: `AnthropicOkHttpClient.builder()` opens the builder, `.apiKey(...)` receives the key, and `.build()` returns the `AnthropicClient`.

```java
import com.anthropic.client.AnthropicClient;
import com.anthropic.client.okhttp.AnthropicOkHttpClient;

AnthropicClient client = AnthropicOkHttpClient.builder()
    .apiKey("my-anthropic-api-key")
    .build();
```

Replace the `"my-anthropic-api-key"` placeholder with the variable holding the string your user entered. This manual setup is the alternative to `AnthropicOkHttpClient.fromEnv()`, which configures the client from system properties or environment variables instead. Your tool doesn't have to export `ANTHROPIC_API_KEY` or set `anthropic.apiKey` first.